**Plugin marketplaces in the Anthropic Rust SDK: read and update, no create or delete**

*I expected organization plugin marketplaces to have full CRUD like plugins do. Why can't I find `create` in Rust?*

Marketplaces have a narrower set of methods than plugins. `client.organization().plugin_marketplaces()` in the Anthropic Rust SDK has no `create` and no `delete`. For reading and changing marketplaces it offers:

| Method | Endpoint | Returns |
| --- | --- | --- |
| `retrieve(PluginMarketplaceRetrieveParams)` | `GET /v1/organizations/plugin_marketplaces/{marketplace_id}` | `PluginMarketplace` |
| `update(PluginMarketplaceUpdateParams)` | `POST /v1/organizations/plugin_marketplaces/{marketplace_id}` | `PluginMarketplace` |
| `list(PluginMarketplaceListParams)` | `GET /v1/organizations/plugin_marketplaces` | `Page<PluginMarketplace>` |

You get the return type by awaiting the call. The resource's other two methods, `validate_archive` and `validate_repository`, are for validation.